**Q: I already have a skill for a similar workflow. If I record another in Cowork, what happens? Does Claude save a duplicate?**

Nothing is saved until you approve it. After you click "Done" on a recording in Cowork in Claude for Mac, Claude starts a Cowork task, reviews the recording, and shows a proposal card in one of two forms:

- **A new skill**, marked NEW. Click "Save" to keep it or "Dismiss" to discard the proposal.
- **An update to an existing skill**, when the recording overlaps one you already have. The card shows which skill the proposal is based on. Click "Update" to apply the changes or "Dismiss" to discard them.

Expand Content on the card to read the skill before deciding. Recording requires a Pro, Max, Ultra, or Team plan.